Hover over a Claude API parameter in one developer's code-editor extension and a tooltip shows a short description and a data handling line. The entry for the parameter that chooses where the model runs still has that line empty.

The parameter is `inference_geo`, part of data residency, the controls for where inference runs and where data is stored. Its data handling status has two parts, and only one carries a qualifier. For HIPAA, the status is Eligible. For zero data retention, the status is also Eligible, but restrictions apply to Covered Models, so the tooltip has to keep that caveat and cannot say just "yes". The endpoint listed as applicable is `/v1/messages` with `inference_geo`.

A correct line reads: "Zero data retention: Eligible (restrictions apply to Covered Models). HIPAA: Eligible. Endpoint: `/v1/messages`."